**`AssistantMessage` and `TextBlock` (Claude Agent SDK for Python)**

`AssistantMessage` and `TextBlock` are classes exported by `claude_agent_sdk` that let a program pick Claude's text out of the messages returned by `query()`, the async function for querying Claude Code. An `AssistantMessage` has a `content` attribute holding blocks, and each `TextBlock` among them exposes its text as `text`.

```python
from claude_agent_sdk import query, AssistantMessage, TextBlock

async for message in query(prompt="Hello Claude"):
    if isinstance(message, AssistantMessage):
        for block in message.content:
            if isinstance(block, TextBlock):
                print(block.text)
```